**Q: Where do I turn on prompt and tool logging for Cowork's OpenTelemetry export for everyone in our org at once?**

That is the **Content capture** setting in Cowork monitoring, which is available on Team and Enterprise plans. Go to **Organization settings > Data and privacy**, and under **Monitoring** open the Cowork item, such as **Cowork and Cowork in the cloud**. Under **Content capture**, tick a checkbox for each kind of content your collector should receive, then save. Your role must be able to change **Data and privacy** settings, as Owner can.

The checkboxes haven't reached every organization yet. If yours doesn't show them, set content capture on each user's device with `otlpContentCapture`, a managed configuration key (device policy).